Only ten models can advise Claude Sonnet 5.6, and a request that picks a different one fails with a 400 error. Claude Sonnet 5.5 and Claude Opus 4.8 are two that don't qualify and must be replaced. The ten are Claude Sonnet 5.6 itself, Claude Opus 5, 5.5 and 5.6, Claude Fable 5, 5.1 and 5.2, and Claude Mythos 5, 5.1 and 5.2. The restriction belongs to the Claude API's advisor tool, a beta feature.